**Retiring ahead of a known kill time**

Some infrastructure kills a process at a moment known in advance. A Claude Code self-hosted runner on such a host (self-hosted environments are a public beta for Team and Enterprise plans) can be given its own retirement time, expressed as an absolute Unix timestamp in seconds, not as a duration. No retirement time is set by default. Pass it as `--retire-at <epoch-seconds>` or through `SELF_HOSTED_RUNNER_RETIRE_AT`. The two forms treat out-of-range timestamps, those earlier than 2001 or later than the year 5138, differently: the flag rejects them, while the variable ignores them.